`hz-android-2d-porting` is an agent skill included in the Meta VR plugin, which is listed in the Claude marketplace. The skill guides the porting of existing Android 2D apps to Meta VR and Horizon OS. Its coverage includes input adaptation, panel layout and design requirements. The stated time to use it is when adapting a mobile Android app for Meta VR.